**Worked example: a month under a pooled group budget in Claude Enterprise**

A pooled group budget gives a group in Claude Enterprise one shared monthly budget. Anthropic's stated aim is that heavy users of Claude are less likely to hit an individual limit early in the month while others leave budget unspent. The team, names, and dollar amounts below are invented for illustration.

**Setup.** An admin creates a pooled budget for a design group. The setup suggests an amount drawn from the group's recent usage, and the admin settles on $2,000 a month. Each member also keeps a member limit of $600, which still serves as a guardrail against unusually high individual use.

**Counting.** Every request is charged against both the group budget and the member limit, and a member stops at whichever runs out first. Priya spends $600 while the group total stands at $1,100, so her member limit is what stops her. Later the group reaches $2,000 when Tom has spent only $200, and the group budget is what stops him.

**Alerts.** Admins with billing permissions get email alerts at 50%, 75%, 95%, and 100% of a budget. Here those points are $1,000, $1,500, $1,900, and $2,000.

**Getting more.** When Priya hits her limit, she can request more from inside Claude, and the request goes to admins for review. A second route runs through smart reports, the Claude Enterprise feature that shows a team's work and its cost: if a spend limit is holding someone back, an admin with billing permission can raise it from the report.